Claude Tag API requirements for managing Bundle plugins start with the organization type: only Claude Enterprise qualifies. The API is in beta, with the header `experimental-claude-tag-2026-10-21`. Beyond the general Claude Tag API prerequisites, you need an Enterprise Admin API key placed in `ANTHROPIC_API_KEY` and the ID of the Bundle, which begins with `capp_`. A Bundle is what gives Claude tools, including plugins, in the Slack channels and workspaces it's attached to.